The finance partner for an engineering group is building a fourth-quarter budget and asks whether a trial of Anthropic's vulnerability scanner will cost anything before the year ends.

With the October 21, 2026 release of Claude Security, Anthropic offered organizations $25,000 in free usage credits each month, for two months. The offer applies to usage through December 31, 2026, so usage after that date falls outside it. Anthropic placed the full terms in its Help Center, which is where the finance partner should check the details before committing figures. The release that the credits accompanied is the version of Claude Security that scans repositories continuously and tracks fixes, available in public beta for Claude Enterprise customers.